**Questions and answers on the session "The expanding toolkit"**

*Which event does "The expanding toolkit" belong to?*
It is a session of Code w/ Claude 2026.

*What change is the session built around?*
According to the session's own description, a group of capabilities moved into the model "over the last year," counted back from the time of that description. Before the move, those capabilities needed heavy scaffolding, that is, a large amount of supporting structure outside the model.

*Which capabilities are meant?*
Four are named. Computer use is one, and writing and running code is another. The remaining two are context management and reliable tool use. The description adds "and more," so these four are examples from a longer list.

*Does the session treat the capabilities one at a time or together?*
It does both. A walk through the capabilities is part of the session, and so is a demonstration of how they compose into agents.

*Is there a historical comparison?*
Yes. "The expanding toolkit" shows what changed between model generations.

*What kind of agent does the session say these capabilities produce?*
The description distinguishes agents that only begin a piece of work from agents that complete it. The session's demonstration concerns the second kind, showing how the capabilities now in the model combine into agents that finish work.